"Was it `--env` or something longer?" A developer wiring up a greenhouse-monitoring assistant remembers the command that starts an agent session but has forgotten what its options are called. Guessing names one at a time is slow.

With `ant`, the Claude Platform command-line tool, each subcommand can describe itself. A subcommand is a resource plus an action, such as `beta:sessions create`. Adding `--help` to the end shows that subcommand's flags and parameters:

```bash
ant beta:sessions create --help
```

This command takes flags such as `--agent`, `--environment-id` and `--title`. Sessions are a beta resource, hence the `beta:` prefix. The suffix works on any subcommand, so `ant files upload --help` answers the same question for uploads. Plain `ant --help` does a different job: it lists the resources.